**Decision guide: briefing page, appendix or neither**

Research produces more material than fits on one page. The `executive-briefing` skill in Anthropic's claude-agent-sdk-demos repository gives Claude rules that sort that material between a one-page briefing and a separate appendix file. For any piece of content, these questions settle where it goes.

**Is it what the audience needs to know and what to do about it?** It belongs in the Bottom Line, a section of two or three sentences. The skill says not to bury the recommendation.

**Is it a finding?** Make it a bullet under Key Findings and attach a data point if one is available. The style guidelines favor numbers and metrics wherever possible and a liberal use of bullet points.

**Does it say what the findings mean for the company or team?** Put it under Implications.

**Is it a pending decision or a next step?** Keep it on the page. Decisions that need to be made are to be highlighted, and next steps are to be clear and come with owners.

**Is it detail or long background?** Move it to the appendix and link to it from the briefing. The skill lists what that separate file contains: the full methodology, complete data tables, source documentation, technical details and extended analysis.

**Does it drive no decision?** The guidelines say to leave such information out of the briefing.

Whatever stays on the page then gets a wording check. Sentences should be short and direct, passive voice is to be avoided, and jargon or technical terms should not appear without an explanation.